A top-level directory named after the Skill's `name` is mandatory for Agent Skill uploads only under the `skills-2025-10-02` beta of the Claude Skills API. The current API, used without that header, also takes an upload whose `SKILL.md` sits at the root, and the stored paths come out the same under either layout. Version objects differ as well: the beta includes a `directory` field that always equals the Skill `name`, and the current API has no such field.